**Clearing space on the Home Screen for now**

Yuki, a wedding photographer, wants her iPhone's first screen free during the off-season. She'd like the daily shoot briefing that Claude built to disappear from view without being destroyed.

Removing is the right action for a widget made with Claude for iOS, in beta on the Pro, Max, and Ultra plans. The steps are:

1. Touch and hold the widget.
2. Tap "Remove Widget."
3. Tap "Remove."

This takes the widget off the Home Screen only. It doesn't delete the widget, and it doesn't stop the widget's scheduled task, the job Claude sets up for content such as a digest. Each run of that task still counts toward Yuki's usage limits. If she wants the runs to end, she can ask Claude or delete the task under Scheduled.